A technical writer at a fintech company is drafting an internal table of the team's trace exports and needs to know which columns she can fill in automatically. Each item from the `anthropic_beta_telemetry_destinations` data source, in the public beta Anthropic Terraform provider, has ten read-only attributes.

`id` is the destination's unique ID (`tdst_...`), and `display_name` is its human-readable name, which is null when none was set. `created_at` and `updated_at` are times. `endpoint_url` and `header_names` describe the endpoint and its registered headers. The nested attributes are `state`, `traces`, `workspaces` and `delivery_health`.

```hcl
data "anthropic_beta_telemetry_destinations" "all" {}

output "destination_ids" {
  value = data.anthropic_beta_telemetry_destinations.all.items[*].id
}
```

Because `display_name` can be null, her table can use `id` to label any row that has no name.